A support desk sorts tickets into billing, bug or feature request with Claude Haiku 5.5. Only a one-word label is needed, and timing at `low` effort showed the call was still too slow. The developer, working in Python, wants the label with no reasoning beforehand.

Claude Haiku 5.5 accepts `"disabled"` as the thinking type in the Messages API, at `high` effort or lower. The response then has only text and tool calls, and the code prints the text blocks.

```python
client = anthropic.Anthropic()

prompt = (
    "Classify this support ticket as billing, bug, or feature "
    "request. Reply with the label only: I was charged twice "
    "for my March invoice."
)

response = client.messages.create(
    model="claude-haiku-5-5",
    max_tokens=1024,
    thinking={"type": "disabled"},
    messages=[{"role": "user", "content": prompt}],
)

for block in response.content:
    if block.type == "text":
        print(block.text)
```

A sample run on the double-charge ticket prints `Billing`.